**Connect failure on attempt two is handled differently from attempt one**

*A `ConnectError` normally lifts the hold in Anthropic's Python Linked billing refresher. On the resend it didn't. Inconsistent?*

The two attempts follow different rules. A second request goes out only after the first was lost, meaning the refresh might already have worked. From then on, the sample (Claude Platform OAuth, beta) accepts only a `200`:

```python
try:
    response = httpx2.post(TOKEN_URL, json=request, timeout=REQUEST_TIMEOUT)
except httpx2.TransportError:
    raise hold_error(
        connection_id, "Two refreshes got no answer."
    ) from None
if response.status_code != 200:
    raise hold_error(connection_id, "The second refresh failed.")
```

`hold_error()` builds a `RefreshOnHoldError`, which says the refresh token must not be sent again. Any transport error triggers it, a connect failure included, and so does any other status, including `429`, a `503` refusal or `invalid_grant`. The stored `hold_reason` remains `"lost"` in all of these cases.